A deployment from `acme/api` that is gated on an environment named `production` identifies itself as `repo:acme/api:environment:production`. A push to the `release` branch of that repository shows up as `repo:acme/api:ref:refs/heads/release`, while a pull-request run appears as `repo:acme/api:pull_request`. The owner and repository stay constant, and the ending follows the triggering event. These strings are values of the `sub` claim in the identity token that GitHub Actions issues. When the workflow uses Workload Identity Federation to reach the Claude API, an Anthropic federation rule is compared with that claim to settle whether the run may authenticate.